**Artifact delete response in Anthropic's Compliance API: `id` or `code_artifact_id`?**

Read `code_artifact_id`. Deleting a Code Artifact with `DELETE /v1/compliance/apps/code/artifacts/{artifact_id}` returns an `ArtifactDeleteResponse` object, and its `code_artifact_id` string holds the ID of the Artifact that was deleted. The object also has an `id` string, but that field is deprecated in favor of `code_artifact_id` and always carries the same value, so it adds no information. The remaining field is `type`, a constant string set to `"code_artifact_deleted"` that confirms the deletion.